**`scripts/check.py` and verification in commerce-agents**

`scripts/check.py` in anthropics/commerce-agents compares the derived `system.md` with the text it comes from. A change to prompt text, a tool description, a skill or a fence notice means `system.md` has to be re-derived. The script is the last step of the first verification line in the repository's CLAUDE.md:

```bash
ruff check . && ruff format --check . && pytest && python scripts/check.py
python scripts/verify_all.py          # adds deploy dry runs and web builds
```

The second line extends verification to deploy dry runs and web builds.